Rafael teaches a software engineering course and wants to explain to his students, step by step, what happens after someone summons the AI assistant in a class repository.

The documentation of Claude Code Action describes the sequence that follows trigger detection. In context gathering, the action analyzes the pull request (PR) or issue, its comments and the code changes. Next come what it calls smart responses: Claude either answers questions or implements changes. For branch management, the action creates new PRs for human authors and pushes directly for Claude's own PRs. Throughout, it posts updates at every step to keep the user informed, and those updates go into the single comment that Claude edits. Rafael can present this as four stages after the trigger: context, response, branches and communication.